Writing a kill switch was next on the to-do list of a backend developer at a trivia-night app. His plan was a small watchdog that would halt automated reviews of agent sessions whenever a viral weekend pushed the day's review costs into the thousands of dollars.

Self-hosted Claude Managed Agents has such a stop built into risk detection, the feature that reviews sessions by calling Claude Haiku 5.5. There is a daily spend limit of $2,000 USD, measured at list prices. When spend reaches that amount, checks stop.

He should plan for both sides of that behavior: the limit bounds a day's review spend, and it also means that checking halts at that point. If the team wants less spend than the limit allows, an administrator can select fewer agents to review. The **Risk detection** page shows administrators the last completed check's cost.